**Why a hook or MCP server starts in the checkout instead of the worktree**

A stdio MCP server, a hook, or a helper script like `apiKeyHelper` may start in the trusted checkout even though the session's `cwd` is a worktree of it. In the TypeScript Agent SDK, on Claude Code v2.1.275 or later, this happens when `query()` receives the checkout's absolute path as the project configuration directory, which these processes then use as their working directory. The option responsible is `projectConfigRoot`.

```typescript
// hooks, apiKeyHelper and stdio MCP servers start in /repos/app
const options = { cwd: "/repos/app-feature", projectConfigRoot: "/repos/app" };
```